Reviewing a pull request for a chess-tutoring app, a teammate notices that the code saves the identifier of Claude's first reply and treats it as a permanent conversation number for the entire game.

Message threads, a beta feature of the Claude Messages API, link turns differently. A create request stores the conversation, including Claude's reply, under that response's `id`. Each later turn must pass the `id` of the newest response as `previous_message_id`, so the saved value changes on every move. In the Python SDK, where `latest` holds the most recent response:

```python
latest = client.beta.messages.create(
    model="claude-opus-5-6",
    max_tokens=1024,
    messages=[{"role": "user", "content": "I played Nf3. Was that sound?"}],
    thread={"type": "continue", "previous_message_id": latest.id},
    betas=["message-threads-2026-08-12"],
)
```

Reassigning `latest` means the next move continues from this response. Claude's earlier reply is not resent, because the thread already stored it.